The Windsor.ai plugin for Claude can change campaigns, posts and listings, and its marketplace listing describes two conditions on those changes. First, Claude asks the user to confirm each change before it runs. Second, any new campaign, ad set or ad is created in a paused state. A Meta Ads ad set made through the plugin, for instance, starts out paused.